**Textbook passage: how long each piece of a per-session sandbox lasts**

Three things belong to a Claude Managed Agents session that runs on a self-hosted sandbox under Anthropic's `cma-sandboxes` Helm chart: a pod, a volume and a transcript. Each one ends at a different moment. Managed Agents is in beta.

The chart implements the sandbox-per-session pattern, in which no session inherits a used sandbox. A fresh one is started for each session, and it can have a filesystem, resource limits and network controls of its own.

*The pod* is the shortest-lived piece. It stops once the session has been idle for the period in `sandbox.idleTimeout`, which is 30 minutes unless the operator changes it.

*The `/workspace` volume* survives that stop and is kept until the session ends. When a message arrives for a session whose pod has stopped, a pod starts on the same volume, so a file written there before a long pause is present afterward.

*The transcript* follows a rule of its own. Sessions are stateful resources, and a transcript persists until you delete it. Managed Agents is not eligible for Zero Data Retention (ZDR); the single exception is self-hosted Managed Agents under Legacy ZDR.

One group of pods exists before any session needs it. The warm pool holds pods ready for new sessions, two by default, as set by `sandbox.warmPoolSize`. The chart keeps this pool on the clusters it supports other than Google Kubernetes Engine (GKE), where no such pods are kept.